Logging what Claude searched for during a streamed Messages API response takes two steps. First, detect the web search tool call, announced by a `content_block_start` event with this content block:

```json
{"type": "server_tool_use", "id": "srvtoolu_xyz789", "name": "web_search"}
```

That block does not show the query. Second, read the `content_block_delta` event that follows, whose `delta` looks like this:

```json
{"type": "input_json_delta", "partial_json": "{\"query\":\"latest quantum computing breakthroughs 2025\"}"}
```

The query is JSON text inside a string, and the field holding it is `partial_json`.